Tom freelances on small websites. He finishes debugging a checkout form in Claude Code and, out of habit, types his next request into the same conversation: rewriting a deployment script that has nothing to do with the form. All the checkout discussion is still sitting there.

When the next job is unrelated, Claude Code's `/clear` command is the right move:

```
/clear
```

There are two reasons to run it between tasks. Old conversation takes up room in the context window, which holds everything Claude knows about the session, and crowds out the files needed next. It also costs tokens on every message Tom sends. A summary from `/compact` would carry some of the checkout history forward, and the deployment script needs none of it.